A developer building a code review bot for a small agency wants to start a fresh conversation for every pull request. She looks for a single call that takes a prompt, starts the work, and needs nothing set up beforehand.

Claude Managed Agents splits this into two steps, and the order is fixed. An agent is a reusable, versioned object holding the model, system prompt and tools. A session is one running instance of that agent inside an environment, the template for the container where tools execute. A session is meaningless without an agent, so in the TypeScript SDK she calls `client.beta.agents.create()` first and passes the resulting ID to `client.beta.sessions.create()`. Because the agent is reusable, each new pull request can get a session that points at the same ID.

```ts
const agent = await client.beta.agents.create({
  name: "Review Bot",
  model: "claude-opus-5-6",
  system: "You review pull requests.",
  tools: [{ type: "agent_toolset_20260401" }],
});

const session = await client.beta.sessions.create({
  agent: agent.id,
  environment_id: environmentId,
});
```